The effort parameter steers how much Claude Opus 5 thinks, and on the Claude API it defaults to `high` for this model. Effort works together with adaptive thinking, the mode in which the model itself decides how much to think. Adaptive thinking is distinct from extended thinking, which is the manual `budget_tokens` mode found on earlier Claude models.